Botify MCP lists eight tools that fall outside its Google, HTML and batch groups. On the plugin's Claude marketplace page they appear as `action_board`, `agentic_catalog_sources`, `ai_gateway`, `ai_visibility_campaigns_list`, `botify_config`, `calculator`, `get_credit_usage` and `knowledge`. Together with seven Google-named tools, five HTML tools and four batch tools, they bring the total to 24.